**Meaning and fix for `was issued on a different platform`**

`fallback_credit_token: was issued on a different platform` is the 400 error for a fallback credit token presented somewhere other than the platform that produced it. Such tokens come with refusals under Claude Platform's fallback credit beta (`fallback-credit-2026-07-01`) and are redeemed on a retry to another model. Only the issuing platform can redeem one. The developer either sends the retry to that platform or removes the token from the request.